Noor has two pieces of guidance for Claude in Slack. One says which Snowflake tables hold the trusted revenue numbers. The other says that replies in `#exec-updates` should be three sentences or fewer. She has been pasting both into every channel's settings.

Claude Tag offers a separate home for each. A bundle is a named set of connectors and other access that Claude takes on wherever the bundle applies, and its **Instructions** section is meant for guidance that should travel with those connectors. The note about revenue tables belongs in the bundle that holds the Snowflake connector, so it reaches each place where that bundle applies. Workspace or channel instructions are for guidance tied to a place, which makes the `#exec-updates` channel's instructions the right spot for the brevity rule.